**What role does the summary message get when I put it back?**

*Python SDK. Is the compaction block a `user` message, or part of my system prompt?*

Neither. It returns to the history as the content of an `assistant` message placed first. For background compaction on the Claude API (beta `compact-2026-09-04`), a swap function needs three inputs: the history list, the summary response, and `sent`, the message count you recorded when starting the request.

```python
def swap_in(history, summary, sent):
    if summary.stop_reason == "compaction":
        history[:sent] = [{"role": "assistant", "content": summary.content}]
```

The slice assignment replaces only the first `sent` messages, so later turns survive. If `stop_reason` is something else, the function changes nothing.